**Pairing session: building an hourly usage dashboard**

Two engineers are using the C# SDK with the Usage and Cost Analytics API. Their report groups by project and project tag, a beta feature with the beta header `analytics-usage-cost-2026-08-24`.

**Ines:** I want hourly usage for last week, by project, `team` and `region`. What goes in `GroupBy`?

**Tomas:** It takes whatever would follow `group_by[]=` in a URL, so these strings:

```
claude_project_id
tags.claude_project[team]
tags.claude_project[region]
```

But that request returns a `400` error.

**Ines:** It's only three entries. The API allows five dimensions.

**Tomas:** The five-dimension limit is fine. `claude_project_id` counts toward it and project tags don't, so you've used one. The trouble is `TimeBucketWidth`. With no other dimension such as `model`, `1h` gives you 3 days and one project tag. You have seven days and two tags.

**Ines:** What are my options?

**Tomas:** Set `1d`, or leave the width unset, and you get 31 days and up to 5 tags. For finer detail there's `1m`, which allows 6 hours and one tag. Set `EndingAt` whenever you set a width.

**Ines:** I need hourly. Could I group by `team` and filter by `region`?

**Tomas:** Yes, in ranges of up to 3 days each. `Tags` nests each key and its values under `ClaudeProject`. In JSON it looks like this:

```json
{"claude_project": {"region": ["emea"]}}
```

To narrow by project, put IDs in `ClaudeProjectIds`. The `ant` CLI equivalents are `--group-by`, `--tags` and `--claude-project-id`.

**Ines:** Does the SDK keep `emea` out of the URL?

**Tomas:** No. The SDK and the CLI put the same forms in the URL, so a filter's key and value can appear in request logs.